Daniel, a freelance data engineer, is tired of assistants that explain themselves at length or wander into extra edits when he only asked them to save his work. He wants wording for a tightly scoped instruction.

The `commit.md` command in the claude-agent-sdk-python repository, a Claude Code custom slash command stored at `.claude/commands/commit.md`, offers a model. After showing the git status, diff, branch and recent commits, it tells Claude:

```
Based on the above changes, create a single git commit.

You have the capability to call multiple tools in a single response. Stage and create the commit using a single message. Do not use any other tools or do anything else. Do not send any other text or messages besides these tool calls.
```

The instruction asks for one commit, with staging and committing in one message. It rules out other tools, other actions and any accompanying text.